Jin Shao, a software engineer at Brex, said in Anthropic's Brex case study that building effective AI applications requires more than a large language model (LLM): "you need knowledge bases, prompt management systems, and robust security controls." According to Shao, Amazon Bedrock, where Brex deploys Claude, provides all of these capabilities in one place, which reduces Brex's integration overhead.